An assistant professor starting her own group worries that larger labs could do any project she proposes. She wants to know where she actually has an edge. The Parameter Fixation Strategy reference in Anthropic's bio-research plugin asks this directly: "What's your competitive advantage?" It is one of four strategic questions in Phase 5 for deciding which project parameter (system, question, tool, application and so on) to keep fixed while the rest stay open.

Four possible sources of advantage are listed:

- unique resource access
- a rare skill combination
- proprietary data or reagents
- a first-mover opportunity

She checks her situation against each item. If her edge turns out to be a collection of reagents for one cell type, that suggests the system as a candidate to fix, and she weighs it against her answers on quick prototyping, nearby expertise and what she enjoys.